**A `pass` on the plugin may belong to a different version**

A monitor that reads only the plugin object from the Claude Enterprise Plugins API can report a clean scan while a newer version, held back for scanning, has another result. The plugin-level result covers just the version that members are served. For the held-back one, called a waiting version and normally the newest, get that version itself and read its own `content_scan`.